**`Context.current()` and `HttpRequest.Builder::header` in raw Claude API requests**

`Context.current()`, `requestBuilder` and `HttpRequest.Builder::header` are the three arguments of the `inject` call that a Java program uses when it reaches the Claude API without the Anthropic SDK, over raw HTTP or another client. They supply the active span's OpenTelemetry trace context, the request under construction, and the method that sets a header on it. Injecting the context into the request headers connects API spans to the application's traces.

```java
W3CTraceContextPropagator.getInstance().inject(Context.current(), requestBuilder, HttpRequest.Builder::header);
```